**Letting Claude decide when a function runs**

Marek maintains an assistant for a shipping warehouse. He wrote a long chain of keyword checks that guesses when a question calls for his stock-counting function, and it misses whenever a worker phrases the request in a new way.

The better fit is a tool on his Model Context Protocol (MCP) server. Tools are one of the three core MCP server primitives, alongside resources and prompts, and they are the model-controlled one. A tool is a function that Claude controls entirely: Claude decides when to call it, and Claude uses the result directly to accomplish the task.

Marek exposes the stock-counting function as an MCP tool and leaves the timing to Claude. His keyword checks no longer have to pick the moment, and the returned count goes to Claude for use in its answer.